An analyst named Ruth is drawing a timeline of a Claude conversation. She labels every timestamp "started at" and then wonders why some replies appear to begin well after the question was asked.

The timestamps come from Get chat messages in the Claude Compliance API, `GET /v1/compliance/apps/chats/{claude_chat_id}/messages`. Each entry in `chat_messages` has a `created_at` date-time whose meaning depends on who sent the message. For a human message, it is the time the person sent it. For an assistant message, it is the time the assistant completed its last content block, a content block being one item of the message's `content` array.

So the assistant timestamps on Ruth's chart mark when a reply finished, not when it began. She relabels human messages "sent at" and assistant messages "completed at".